A script that Tomás wrote to edit his company's trusted identity providers keeps failing, although he pasted in the organization's Admin API key. He maintains tooling for a game studio and assumed that this key opened every organization-level call.

The credential is the problem. Update Federation Issuer, the beta Claude API endpoint at `POST /v1/organizations/federation_issuers/{federation_issuer_id}` that edits a registered external OIDC provider, does not accept Admin API keys. It requires an OAuth access token with the `org:admin` scope, and there are two ways to get one. The first is a login command:

```bash
ant auth login --scope org:admin
```

The second is a workload identity federation rule. Tomás passes the resulting token in the `Authorization: Bearer` header. Even with that token, an issuer that backs a rule with a scope other than `workspace:developer` or `workspace:inference` may need a Console session to update.